A veterinary clinic chain runs its appointment-lookup MCP server inside a Kubernetes cluster. Its one backend developer would like Claude to call that server, and she wonders how many moving parts she would have to assemble.

MCP tunnels on Claude Platform cover this case. They give Claude a route to MCP servers that are reachable from the cluster. The feature is in research preview, so her first step is to request access at claude.com/form/mcp-tunnels.

Once she has access, the Anthropic Helm chart installs the tunnel stack on her cluster as a single Deployment. The chart also attaches that Deployment to a tunnel, and she has two choices there. With programmatic access, the chart's setup hook can create the tunnel during install. Otherwise she creates a tunnel in the Claude Console first and points the chart at it.